# Troubleshooting: a Managed Agents deployment update is rejected or seems to have no effect

This entry covers the Claude API's beta endpoint `POST /v1/deployments/{deployment_id}`, which edits a Claude Managed Agents deployment.

**A 400 after enabling async tools.** The `async_tools` setting decides whether the agent in future sessions can keep working and answer messages while its tool calls are running. With `enabled`, the request gets a 400 when any model that the agent can use lacks support for async tools. Null is also invalid for this field, so omit it to keep the present setting.

**Async tools changed, but a run in progress behaves as before.** The setting applies from the next run.

**The budget is refused.** A `budget` is a spend ceiling for future sessions, and it requires that the deployment agent's model has a public list price. Without one, the request is rejected. A multiagent roster gets a further check: it is re-validated in full each time a fire copies the cap, and that check fails closed in the same way.

**New sessions have no cap.** Look for an update that sent `"budget": null`. That clears the ceiling, and sessions created afterwards are uncapped. A new budget value replaces the old one in full.

**The initial events list is out of range.** `initial_events` needs at least 1 event and allows at most 50. It cannot be cleared, and what is sent replaces the entire earlier list.

**A text field breaks its limits.** Compare the body with these rules:

- `name` must be non-empty, allows 256 characters and cannot be cleared.
- `environment_id`, the environment where sessions run, allows 128 characters and cannot be cleared.
- `description` allows 2048 characters, and an empty string or null clears it.